**Q: I noticed the S&P Global earnings preview never seems to say "trailing P/E" or "forward P/E". That's deliberate, isn't it?**

A: It is deliberate. The Ratio Nomenclature Rule in the `earnings-preview-single` skill, part of the S&P Global plugin in Anthropic's `anthropics/financial-services` repository, says every valuation ratio must be explicitly labeled LTM (Last Twelve Months) or NTM (Next Twelve Months). The words "trailing" and "forward" are never to be used as labels. The rule also covers the competitor comparison table, where both the LTM and the NTM price-to-earnings ratio (P/E) must be computed and displayed, so showing only one of them does not satisfy the skill.